Giving an agent MCP tools and giving it a custom skill happen in different places when the agent is built visually for Claude Managed Agents (beta). Anything from the organization's skill library, whether an Anthropic skill or a custom one, is attached under Skills. The pre-built agent toolset and MCP tools are selected under Tools. The Claude Console agent builder presents the two as separate fields.